To avoid overflowing a Claude model's context window, find out roughly how many tokens a request will use before submitting it. A conversation that has grown over many turns, for example, can be measured first and compared with the model's limit, which is up to 1M tokens depending on the model. The Claude API tool for this advance estimate is the token counting API.